**Claude Haiku 5.5, thinking disabled, JSON output, custom tools. It sometimes returns JSON without calling the tool it needs. Fix?**

Switch those requests to adaptive thinking. With thinking off, Claude Haiku 5.5 can skip a tool call that it needs when the output is JSON. The rule on the Claude API is that a request combining JSON output with your own tools should use adaptive thinking.

In practice, replace this setting:

```json
"thinking": {"type": "disabled"}
```

with this one:

```json
"thinking": {"type": "adaptive"}
```

Removing the `thinking` parameter from the request is the other way to enable adaptive thinking, so either change addresses the skipped call.